**Finding the rate-limit entry for a given API surface**

Limits for the Files API appear under `files`, and those for the Skills API under `skills`. The Message Batches API uses `batch`, the Token Count API uses `token_count`, and the Messages API web search tool uses `web_search`. A family of models is marked `model_group`. In the Claude API's List Organization Rate Limits response (`GET /v1/organizations/rate_limits`), these labels are the values of each entry's `group.type`.